Two administrators at a university department share the job of setting up connectors so that staff connect without signing in to each one. One says she already asked the vendor's sign-in service to trust their organization; the other can't tell whether the request ever went out.

For enterprise managed authorization (auto-connect), Claude's Compliance API logs this step as `mcp_server_managed_auth_issuer_registered` in `GET /v1/compliance/activities`. The activity means that an administrator asked an MCP server's authorization server to trust an identity issuer, and it is recorded whether the server accepted, refused or gave no clear answer.

An empty result proves less. Most attempts that ended before Claude tried to send the request, such as an administrator declining at the authorization server's sign-in page, are not recorded. Rarely, an attempt that got further may go unrecorded too.